**Getting hundreds of people their accounts**

Priya runs IT for an engineering consultancy. She invited twelve testers to Claude Enterprise one at a time, and she doesn't want to repeat that for 400 staff.

Claude Enterprise has three ways to provision users, meaning to create their accounts:

- **SCIM** (System for Cross-domain Identity Management) syncs users automatically from the company's identity provider (IdP). This is the recommended method.
- **Just-in-Time (JIT)** creates each user at their first single sign-on (SSO) login. Setup is simple, but administrators get less control over access.
- **Manual** provisioning means admin-managed invitations through the Admin Console. It works best for small, controlled pilots.

Her twelve invitations were the manual method, which suited a pilot. For the full rollout, SCIM removes the hand work because her IdP drives the sync. JIT is the simpler alternative if she accepts reduced control.